`ant auth logout --all` revokes the tokens on the server and removes every `ant` CLI profile and credential. It is the cleanup after an `org:admin` sign-in to a Claude Console organization when the profile you signed in under is your only one, and it stops that profile from staying active. With another profile available, reactivate whichever was active before the sign-in instead.

```bash
# No other profile:
ant auth logout --all

# Another profile exists, and default was active before:
ant profile activate default
```